**Q: I selected three roles for a managed Claude connector and expected the Scopes step to let me give each role its own permissions. What am I missing?**

The Scopes step isn't per role. In the Managed authorization setup for Enterprise-managed auth, available on Claude's Team and Enterprise plans, that step is where you choose which permissions Claude can request when members connect, and your choices apply to every role you selected on the Roles step. All three of your roles get the same set there. To narrow permissions for a specific role, use that role's Connectors tab instead. Roles are found under Organization settings > Roles.